"Text embedding" is the term for a numerical representation of a piece of text. Once text has this form, an application can measure semantic similarity, meaning how close two passages are in what they say. Search, recommendations, and anomaly detection are typical tasks that build on that measurement. Developers on Claude Platform obtain embeddings from a third-party provider such as Voyage AI by MongoDB, since Anthropic offers no embedding model of its own.